A junior banker lists where the money for an acquisition comes from and where it goes, and the two totals refuse to match. He is tempted to type a number into one line until they do.

According to Anthropic's lbo-model skill, part of the model-builder plugin in the financial-services GitHub repository, when two sections of an LBO (Leveraged Buyout) model must be equal, such as Sources = Uses, one item is typically the "plug," meaning the balancing figure. The skill lists this among common problem areas and gives the method: identify which item is the plug, then calculate it as the difference. Because the skill requires every calculation to be an Excel formula, the plug is written as a formula and updates when inputs change. Its verification checklist later confirms that Sources and Uses balance exactly and that plug items are calculated correctly.